A second copy of a workspace, or an apply that fails, can trace back to an earlier run that never finished cleanly. If that run hit a server error, lost its connection or was interrupted, the Anthropic Terraform provider may have created the object without it reaching state, the record of what Terraform manages. Before applying again, look for the object. When you find it, bring it into state with an `import` block. Each resource's reference page on the Terraform Registry shows its import ID.